**Why `.text` gives nothing with a Claude Opus 5.6 advisor**

Getting nothing from `.text` is expected when code reads it unconditionally and the Claude API advisor tool (beta) consults Claude Opus 5.6 or another advisor model that encrypts its output. That advice is unreadable to the developer, and sending it back on a later turn is its only use. It lives under `encrypted_content`. Guarding on the content type avoids the bad read, as in this Python example for a Messages `response`:

```python
for block in response.content:
    if block.type != "advisor_tool_result":
        continue
    if block.content.type == "advisor_result":
        print(block.content.text)
    elif block.content.type == "advisor_redacted_result":
        pass  # encrypted_content: replay only
```